Permit checks for a film location-scouting service pile up unanswered while the agent cheerfully goes on comparing rooftops. The client was written to reply only when the agent stops and asks.

That design breaks in a Claude Managed Agents (beta) session with async tools, where the agent can continue while a call waits for your answer. The signal the client depends on, `session.status_idle` with a `stop_reason.type` of `requires_action`, is emitted when the session has nothing else to do. It can come much later or never.

Answer each call when its own event arrives: `agent.custom_tool_use`, `agent.tool_use`, or `agent.mcp_tool_use`. Send `user.tool_confirmation` if `evaluated_permission` is `ask`, and send `user.custom_tool_result` once an allowed custom tool has run. Reconnecting needs care too. The idle event's `stop_reason.event_ids` list can be incomplete with async tools, so also answer the calls in the event history that are still waiting.